**Q: In Firefox the Claude panel appears in Google Docs but nothing I ask for ever finishes. Also, where's the microphone, and can I pass a task from Sheets to Slides like I do between Excel and PowerPoint?**

Firefox is the reason for the first problem. The Claude for Google Workspace beta does not support it: the sidebar loads, but actions do not complete. Use Chrome, Edge, or Safari.

There is no microphone to find, because voice dictation is not available in the sidebar.

The handoff you're describing is "Work across apps", which passes a task between Excel, Word, and PowerPoint. It is a Microsoft 365 feature and is not available in Google Workspace.